**Reference notes: where Claude Enterprise admins review and manage settings**

Anthropic's November 5, 2026 update gave Claude Enterprise admins two new places to work: the security center, then in beta, and the centralized management console, then generally available.

**Organization settings: the security center.** Here a security team sees how its settings for chat, Cowork, and Claude Code compare with the configuration that Anthropic recommends. A control's entry gives the current value, a recommended value if there is one, and a link to the setting itself, and new or recently changed settings are identified. Loading the page triggers a fresh check of the configuration, which keeps automatically checked controls in line with current settings. Attestations give admins a shared workspace in which to run a security review together, recording each control's current state, accepting risks, and flagging issues.

**admin.claude.com: the parent console.** Centralized management serves the parent organization, the entity that represents a company across its Claude Enterprise and Claude Platform organizations. Company-wide settings are handled once in this console for the organizations under the parent, rather than in each organization's settings. They include single sign-on, directory sync (SCIM), domain verification, groups, and Compliance API keys.

**The Compliance API touches both.** Organizations that have the Compliance API can use it to read the same results that the security center page shows, and Compliance API keys are among the company-wide settings managed at admin.claude.com.